A developer setting up Anthropic's small-business plugin for her family's plumbing business wants to know where the email-writing rules live. The outreach-composer skill, which writes prospect messages and follow-up sequences in the owner's voice, relies on five reference files:

- `shared/voice-profile.md` holds the owner's voice and is shared by every skill that writes in the owner's name.
- `reference/sequence_patterns.md` gives structure and cadence by scenario.
- `reference/slop_test.md` is the checklist that catches machine-written copy.
- `reference/output_template.md` defines how sequences are presented for approval.
- `reference/gotchas.md` lists the failure modes that get owners to stop using the skill.

To understand how follow-ups are spaced she would read the sequence patterns file, and to see how robotic phrasing is caught she would read the slop test file.